Work has stalled on a cosmetics brand's internal formulation-notes assistant because two admins each assume the other is handling the safeguards rollout. The developer needs a clean split of duties to send them.

Enterprise Frontier Safeguards (EFS), in beta on Claude Platform on AWS, divides the work among three roles:

- **Cloud admin:** runs a setup file from the Claude Console for Amazon S3. The file creates the bucket and a key and gives Anthropic access.
- **Organization Admin:** works in the Claude Console to connect the bucket, turn on EFS for each workspace, and attach any key.
- **Reviewers:** people at the company who review Safety Cases once setup is done.

Creating the bucket and connecting it are different jobs, so both admins have a task.